**With LILT's Claude plugin, I can pick between AI translation and human-verified translation just by prompting, right?**

Right, according to LILT's listing in the Claude marketplace. It says you can submit content with a simple prompt for brand-aligned translation, meaning translation that fits your brand, and that the work can be done either by customized AI or as human-verified translation. LILT states that this ensures "the highest quality while you maintain full control," which is the company's claim about its own service. The plugin's tool list includes both `translate_text` and `translate_files_with_verification`, alongside tools named `check_job_status`, `download_job` and `get_credit_balance_information`.